At a regional hospital supplier, the head of digital projects is asked whether one tool could serve finance, sales and operations alike, instead of only the engineering group. He reads the Claude Marketplace listing for Tines 3B to see whom it addresses.

The listing calls Tines 3B "the complete environment for enterprise AI." That phrase is the listing's own description. It goes on to say that the product gives teams across the organization a secure way to build, deploy and operationalize software. It also names three places where those teams can put AI to work: their business systems, their data and their organizational knowledge. On the listing's account, the intended users are therefore teams throughout a company, which matches the question he was asked.